**Claude for Outlook in US Government and national clouds**

Anthropic's multi-tenant Entra application is present only in the global cloud. A Microsoft 365 tenant in GCC High, DoD, or 21Vianet (China) consequently needs an Entra application of its own, supplied to Claude for Outlook through `graph_client_id`. A second setting names the cloud: GCC High uses `us-gov-high`, DoD uses `us-gov-dod`, and 21Vianet uses `china`. Commercial and GCC tenants correspond to `global`, which is the default and can be left out. The setting that takes these values is `graph_cloud`.